The knowledge-base sync pipeline is the fifth Zoom Virtual Agent scenario in the virtual-agent skill of the Zoom plugin, a partner-built Claude plugin in anthropics/knowledge-work-plugins. The skill recommends web sync for documentation that can be crawled and a custom API connector for pull/push synchronization with an external CMS (content management system). It also advises re-running the sync on the content release cadence.